One item on the checklist for a hand-written browser executor concerns what gets copied from Claude's call into the answer. With the Claude API's browser use tool, `browser_toolset_20260801`, each `tool_use` block arrives labeled with the toolset it came from, and each `tool_result` sent back in the next `user` message has to repeat that label. A turn with three calls therefore produces three results, each containing:

```json
"toolset_name": "browser"
```